**Organization settings > Connectors**

**Organization settings > Connectors**, at https://claude.ai/admin-settings/connectors, is where a Claude Team or Enterprise organization chooses which connectors its members can add. The choice covers a plugin's bundled connectors as well. It is a separate control from plugin availability, the setting that makes a plugin hidden, available to install, installed for everyone, or required.